Middleware registered on an Anthropic SDK client is invoked per attempt rather than per API call. A middleware is code that wraps the sending of a request and the receipt of its response. When the SDK retries a request automatically, that retry travels through every middleware again, just as the first attempt did. A timing middleware therefore takes one measurement for each attempt, and a logging middleware writes its output once for each attempt.